**`guest_policy`: label, value type and lookup order**

`guest_policy` holds a guest policy object that sets what Claude does while a Slack guest is in the channel. Its claude.ai label is **How should Claude work in channels with guests**. In the Claude Tag API, a Claude Enterprise-only beta, the channel's value applies if there is one, then the workspace's, then the one in the organization's Slack defaults. With none set, this applies:

```json
{"type": "restrict"}
```